Lena, a data journalist, is comparing ways to gather rental listings for a story. Collecting pages is only part of her job, so she checks whether the plugin she is considering for Claude has anything for working with sets of data: their contents, their structure and which ones exist.

Apify's listing in the Claude marketplace shows four dataset tools in the plugin:

```
get-dataset
get-dataset-items
get-dataset-list
get-dataset-schema
```

Each name starts with `get-dataset`. One stands alone, and the other three add a suffix: `-items`, `-list` and `-schema`. By their names, they refer to a dataset, its items, a list of datasets and a dataset's schema. They sit in the same plugin as Apify's tools for finding Actors, which the listing describes as tools that extract structured data from social media, e-commerce, search engines, maps, travel sites or any other website.